A program officer at a family foundation works from a list of charities she exported two years ago. She suspects some descriptions are stale and wonders whether asking Claude would simply give her another old snapshot.

With the Benevity connector enabled, Claude accesses Benevity's database of nonprofit organizations in real time, and the organization profiles in that database are updated regularly. When she asks about a charity's mission statement, programs, or geographic focus, Claude consults the database as part of the conversation. The connector is available on paid Claude plans (Pro, Max, Ultra, Team, or Enterprise) and can be enabled from Settings > Connectors without a Benevity account.